**Q: Checking my reading of `renderKPI` in the build-dashboard skill: a metric that didn't move at all still gets styled as positive?**

Yes. In the build-dashboard skill of Anthropic's data plugin (knowledge-work-plugins repository), `renderKPI` fills in a KPI card and treats a period-over-period change of zero or more as positive. Such a change gets a `+` sign and the class `kpi-change positive`. Anything below zero gets `kpi-change negative`. The number is printed to one decimal place and followed by "% vs prior period". Here `pctChange` is the computed percentage and `changeEl` is the card's change element:

```javascript
const sign = pctChange >= 0 ? '+' : '';
changeEl.textContent = `${sign}${pctChange.toFixed(1)}% vs prior period`;
changeEl.className = `kpi-change ${pctChange >= 0 ? 'positive' : 'negative'}`;
```

A flat metric therefore reads "+0.0% vs prior period". This code runs only when the previous value exists and is not zero.